A moving company's developer reuses an agent definition from another project to build a box-count estimator. Saving it fails with a `400` error whose message ends in `web_search is turned off`. The estimator never needed to search anything, and the tool simply came along with the copy.

A self-hosted Claude Managed Agents server compares each agent with its `web_tools` settings. Until the two agree, both saving the agent and starting a session with it return `400`. The end of the message gives the cause, and a phrase such as `web_search is turned off` means that web tools are off on the server.

Either side can change. An agent that needs the tool requires turning on web tools on the server. For this estimator, the simpler fix is to set `"enabled": false` in the agent's entry for that tool and save again.